Gwen is the provider-contracting agent of the health insurer Curative. It works a deal with a healthcare provider from the initial outreach through to signature, and it takes both inbound and outbound leads. Smaller agents surround it: they review its rates, check its messages, answer its questions and escalate to humans when pricing is non-standard. One run of Gwen deals with one provider, mostly on Claude Opus, which means nothing from other deals influences it.